The write-spec skill of Anthropic's product-management plugin tells Claude to write acceptance criteria in one of two forms: a checklist or Given/When/Then format. In the latter, Given states a precondition or context, When states the action the user takes, and Then states the expected outcome. The skill's example reads:

- Given the admin has configured SSO for their organization
- When a team member visits the login page
- Then they are automatically redirected to the organization's SSO provider